A planetarium's show-scheduling code lives on GitHub, and next season's program sits in a file on the developer's laptop. An agent updating the scheduler needs both within reach.

Claude Managed Agents provides a resource type for each. The code is mounted as a `github_repository` resource, which takes the URL plus an optional `mount_path` and `checkout`. Its token, the `authorization_token`, is supplied at session setup.

The program file is uploaded through the Files API and attached in this shape:

```
{type: "file", file_id, mount_path}
```

A file attached this way is read-only, so the agent can consult the program but not change it.

The repository mount is filesystem-only. Opening a pull request also requires the GitHub MCP server: the agent edits in the mount, pushes the branch via `bash`, and opens the PR with the MCP `create_pull_request` tool.